**What's the relationship between an environment and a session in Claude Managed Agents? If two sessions point at the same environment, do they end up in the same container?**

They don't. In Claude Managed Agents (beta, enabled with the header `managed-agents-2026-04-01`), an environment is the definition of the sandbox your agent runs in. You create the environment a single time and then supply its ID whenever you start a session. Any number of sessions can reference that one environment, yet every session receives a sandbox of its own: a fresh Linux container, isolated from the others. What the sessions have in common is the configuration, and the running container is separate for each.